Months ago, Tomasz, a systems administrator at a logistics company on Claude's Enterprise plan, deliberately shut off two tools that let Claude make changes through the Microsoft 365 connector. He has now heard that such tools will start switching on, and he wonders whether his earlier decision will be undone.

His decision will stand. Anthropic's Claude changelog says that saved settings are kept when the connector's off-by-default write tools begin gradually turning on, starting December 9. A tool or connector set to Blocked stays Blocked. The rollout, which applies to eligible Team and Enterprise organizations that first added the Microsoft 365 connector before November 9, only reaches write tools that are off by default and that no admin has blocked; those turn on with "Always ask." Tomasz's two blocked tools fall outside that group. The same would hold if he had set the whole connector to Blocked.